# What the organization-wide plugins and skills switch changes

A Claude Team or Enterprise organization has one switch that turns plugins and skills off for every member. An Owner finds it under **Policy** in **Organization settings**. When **Organization settings** lists **Plugins & skills** or **Skills**, **Policy** is a tab on that page; otherwise it is a page under **Library**. Turning the same switch on again restores plugins and skills.

The switch reaches several Claude products, and the effect differs in each.

**claude.ai.** Members can neither add nor use plugins, and the organization's own skills go off with them. A member who opens **Customize > Plugins** (or **Plugins**, if the sidebar shows that instead) sees a notice that Skills is turned off, such as **Skills must be enabled in order to use plugins.**

**Cowork.** Tasks on members' computers begin with no plugins, and that includes plugins members added to Cowork themselves. The skills that sync from claude.ai are missing too.

**The Code tab of Claude Desktop.** Sessions start without the plugins and skills that sync from the organization and from members' accounts. One exception applies here: a plugin that a member installed with Claude Code on their own computer still loads.

**The Claude Code command line.** It stops loading the plugins it syncs from members' claude.ai accounts.

**The Claude Science desktop app.** It no longer gets the organization's plugins or the skills from claude.ai.

A plugin's hooks follow the plugin. Once a plugin stops loading, its hooks stop running. Availability makes no difference: of the levels an Owner can set for a plugin (hidden, available to install, installed for everyone, or required), even **Required** doesn't keep the hooks running.

Before using the switch, note that Claude Desktop may remove synced plugins and skills from members' computers, and members' changes to them aren't restored later.